**I know the grouping limits for project tags. Do I need to learn a whole new set for chat and session tags?**

Mostly not. In the Claude usage and cost analytics API (beta, header `analytics-usage-cost-2026-08-24`), `tags.claude_apps[<key>]` follows the project tag limits with two differences. On its own, it allows 31 days with `1d` buckets, 3 days with `1h`, and 6 hours with `1m`.

The first difference appears when you add `claude_project_id`:

```
group_by[]=claude_project_id&group_by[]=tags.claude_apps[cost_code]
```

Here `time_bucket_width` (Java, PHP: `timeBucketWidth`; C#, Go: `TimeBucketWidth`) must be `1d` or not set, so hourly and per-minute buckets are out. The second difference is that combining it with any other tag cuts the longest range to 3 days. A request that breaks a limit returns a `400` error.